**A colleague told me the Cloudglue plugin for Claude has a single search tool and nothing for splitting a video into parts. Is that accurate?**

No, your colleague is mistaken on both points. The Cloudglue plugin by Aviary Inc., which works with video collections through Cloudglue's video understanding platform, includes two search tools: `search_video_moments` and `search_video_summaries`. It also includes two segmentation tools, meaning tools for dividing a video into segments: `segment_video_camera_shots` and `segment_video_chapters`. As the names show, one search tool refers to moments and the other to summaries, while one segmentation tool refers to camera shots and the other to chapters. These four are among the ten tools on Cloudglue's Claude marketplace listing.